**`completed` as a `status.type` value**

`completed` is the `status.type` that a Claude Academy enrollment in the Admin API has once the member has completed the course, and it is final. Only this status has the field `status.completed_at`, which holds the completion time or `null` when the date isn't known. Anthropic can add statuses, so an unrecognized value should count as not completed. In Python, on a parsed enrollment:

```python
finished = enrollment["status"]["type"] == "completed"
```